**Q: What does "ADVISABLE" mean in a privacy-legal policy-monitor sweep?**

ADVISABLE is the lower of the two gap classifications that the policy-monitor skill uses in sweep mode. The skill belongs to the privacy-legal plugin in the GitHub repository anthropics/claude-for-legal, and its sweep compares saved privacy outputs with the current privacy policy. A flagged gap is an ADVISABLE update when the policy is silent on the practice but not in conflict with it. In the skill's terms, the processing is defensible without updating the policy, but cleaner with the update. The other classification, REQUIRED, applies when the policy makes a commitment that the output contradicts, or when processing is occurring with no policy coverage at all.